Five models discarded Claude Fable 5.2's `thinking` blocks on the Claude API on 2026-11-25: Claude Opus 5, Haiku 5.5, Sonnet 5.5, Opus 5.5 and Fable 5.1. The pattern is general, because no earlier-released model reads blocks from Claude Fable 5.2 or Claude Mythos 5.2. Any fallback to an earlier model, refusal fallbacks included, gets a 200 whichever `prefix_mismatch_behavior` mode is set and runs without that reasoning. Preserved thinking calls this a downgrade and labels the drops `model_binding_mismatch`.